**Designing a table for listed profiles**

Samuel is a database developer at an event ticketing company. He has been told to mirror the organization's Claude API user profiles into a local table and has been guessing at column names from a colleague's description.

The example response of the beta List User Profiles endpoint, `GET /v1/user_profiles`, shows what a profile in the `data` array contains. It has `type: "user_profile"` and an `id` such as `uprof_011CZkZCu8hGbp5mYRQgUmz9`. The other simple fields in the example are `access_type` (`"application"`), `name` (`"Example User"`), `enforcement_status` (`"unrestricted"`), and the timestamps `created_at` and `updated_at` (`"2026-03-15T10:00:00Z"`).

The remaining fields are structured. `enforcement_actions` is an array, empty in the example. `metadata` and `policy_attestations` appear as empty objects, while `external_user_details` and `programs` are objects with nested fields. Samuel gives the simple fields their own columns and stores the structured ones as JSON.